**A 400 error when the last message has the assistant role**

A Claude API call to Claude Opus 5.5, Claude Sonnet 5.5, Claude Fable 5.1 or Claude Haiku 5.5 fails with a 400 if its messages finish on an assistant message. Code that resumes a reply truncated at `max_tokens` by resending the partial text as the final assistant message hits this error on every one of those four current models, even though the legacy `claude-haiku-4-5` accepts the same pattern. The rejected pattern is known as assistant-message prefill.